Where an agent's sandbox comes from depends on how a developer builds on Claude Platform. With direct model access through the Messages API, supplying the sandbox is the developer's job. A developer who wants Anthropic to host a Linux container, or who wants a prebuilt agent harness paired with a self-hosted sandbox, gets that choice from Claude Managed Agents.